At a small bookkeeping service, staff retype supplier bills into a ledger by hand. The bills arrive as loose text, each vendor laying things out differently, and the developer wants his program to receive named values it can store.

This is a data extraction job, and structured outputs on Claude Platform suit it. With structured outputs, the request carries a JSON schema and Claude's response follows that schema, so unstructured text becomes fields that application code can read. For an invoice, the schema can name the invoice number, date, customer name, line items and total. Text such as "Invoice #12345, Date: 2024-01-15, Customer: Acme Corp, Total: $500.00" goes in the user message, and the reply comes back arranged under those fields. Python developers describe the fields as a Pydantic model and pass it as `output_format` to `client.messages.parse`.